**Worked example: describing `get_current_datetime` to Claude in Python**

Suppose you have a Python function called `get_current_datetime` that returns the current date and time in a chosen format, and you want to offer it to Claude as a tool. Claude tool use needs a tool specification for it, which you can assemble in four moves.

Choose the variable name first. A consistent pattern like `function_name_schema` keeps the code organized, and here it gives `get_current_datetime_schema`.

Next, fill in `name`, the first of the specification's three main parts, with the function name.

The second part, `description`, states what the tool does and when to use it.

Finish with `input_schema`, the actual JSON schema for the arguments. It describes the function's parameters in standard JSON Schema format, with type information and a detailed description for each argument. This function has one parameter, `date_format`, whose type is `string` and whose description says that it uses Python's strftime format codes.

The assembled result:

```python
get_current_datetime_schema = {
    "name": "get_current_datetime",
    "description": "Returns the current date and time formatted according to the specified format",
    "input_schema": {
        "type": "object",
        "properties": {
            "date_format": {
                "type": "string",
                "description": "A string specifying the format of the returned datetime. Uses Python's strftime format codes.",
                "default": "%Y-%m-%d %H:%M:%S"
            }
        },
        "required": []
    }
}
```

The key `description` appears at two levels. The outer one explains the tool as a whole, and the one inside `date_format` explains that single argument.